**Design note: reporting prompt growth for a Claude application**

**Goal.** A team keeps instructions in `CLAUDE.md` under git and wants a small Python script that prints how far uncommitted edits move the file's token count.

**Decision 1: two calls, one subtraction.** The Claude API's `count_tokens` endpoint holds no state between requests. The script therefore counts the old text, counts the new text independently, and computes the difference itself.

**Decision 2: one model ID for both calls.** Token counts depend on the model, and the ID should match the one used for inference. The team runs `claude-opus-5-6`, so that ID sits inside the shared `count` helper and applies to both versions.

**Decision 3: no `tiktoken`.** OpenAI's tokenizer was rejected because it should not be used for Claude; the endpoint supplies the accurate numbers.

**Implementation, with the Anthropic Python SDK:**

```python
from anthropic import Anthropic
import subprocess

client = Anthropic()
def count(text: str) -> int:
    return client.messages.count_tokens(
        model="claude-opus-5-6",
        messages=[{"role": "user", "content": text}],
    ).input_tokens

before = subprocess.check_output(["git", "show", "HEAD:CLAUDE.md"], text=True)
after = open("CLAUDE.md").read()
print(count(after) - count(before))
```

The variable `before` holds the file as committed at git `HEAD`, and `after` holds the copy on disk. Should the team change its inference model, the ID in `count` has to change with it.